Lucía has read Claude Code's proposal for reorganizing her podcast app's settings screen and likes all of it. Last week she confirmed every small change by hand, and today she'd like fewer interruptions.

She selects "approve" to accept the plan, and Claude works through its list items. How Claude proceeds from there is determined by the permission mode. Depending on the mode, Claude Code can:

- ask her at each step,
- auto-accept file edits, or
- run in auto mode, with a background safety check screening most actions.

For fewer prompts, Lucía can use either of the last two. Auto mode's safety check screens most actions, which is not the same as all of them. When she wants to follow the work closely, the mode that asks at each step still fits.